A developer maintains an agent that drafts grant proposals for nonprofits. Its model replies come back whole, through a relay service and two proxies. She is filling in how long each of them should wait for a response and has been guessing at the number.

Self-hosted Claude Managed Agents supplies the value to use. The server setting `limits.model_call_timeout` is 20 minutes by default. When replies don't stream, the read timeouts of the model gateway (her relay) and of its proxies should match that setting. With the default in place, she raises the relay and both proxies to 20 minutes. If her server sets another value, she matches that value.

This adjustment applies in two cases. It is the first step in turning streaming off, and it is the fix when only long replies fail on a server whose replies don't stream.